A medical writer has an afternoon to finish a draft trial protocol and wants to know when she must be at the keyboard to answer questions and when the files get written.

Step 4 of the clinical-trial-protocol skill, published in Anthropic's anthropics/healthcare GitHub repository, follows a set order while producing protocol Sections 8-11. It first verifies that Step 3 is complete. It then performs the sample size calculation, asking the user for parameters and running the calculator script. Next it reads the protocol template, taken from the metadata, along with shared guidance, and synthesizes the operational and statistical content for Sections 8-11. It writes the output files after that: the new sections, then the concatenated draft. Last, it updates the protocol and intervention metadata. Her statistical inputs are therefore needed early, right after the completion check and before any section text is synthesized.